**I'm new to Anthropic's Terraform provider and I'm looking up an existing Managed Agents agent. What can I find out about how its web search tool is set up?**

Retrieve the agent with the `anthropic_beta_agent` data source and look at the `tools.agent_toolset_20260401.configs.web_search` block. It has five attributes:

- `allowed_domains` is a List of String.
- `blocked_domains` is also a List of String.
- `enabled` is a Boolean.
- `permission_policy` is a nested object holding the permission policy for tool execution.
- `user_location` is a nested object holding the approximate user location for search result localization.

All five are read-only, so the data source reports their values and does not accept them as arguments. The only required argument of `anthropic_beta_agent` is `agent_id`, the unique identifier of the agent to retrieve.